Aisha joined a fitness-tracker company on Monday as a junior data analyst. She has inherited a PostHog project built by people who have since moved to other teams. She doesn't know what the app records, where earlier work is kept, or what some PostHog concepts mean.

According to its Claude marketplace listing, the PostHog connector offers three ways to get oriented. First, users can browse event and property definitions, which the listing presents as the way to understand their data model. Aisha can look through them to learn what the app tracks. Second, users can search across all PostHog entities, which helps her find whatever her predecessors left behind. Third, users can look up PostHog docs for context, which covers the unfamiliar concepts.

Since the connector works through natural conversation, Aisha can ask for each of these in ordinary sentences from Claude.